**I'd love to get pinged whenever my agent stops and waits on a person. How would that look in Python with Claude Managed Agents?**

Subscribe to `session.status_idled`, which Managed Agents (beta) emits when the agent is awaiting input, such as a tool permission approval or a new user message. The webhook holds only a type and an ID, so fetch the session and act on that. Here `client` is `anthropic.Anthropic()`, `event` is the result of `client.beta.webhooks.unwrap()`, and `notify_user` is your own function:

```python
if event.data.type == "session.status_idled":
    session = client.beta.sessions.retrieve(event.data.id)
    notify_user(session)
return "", 204
```

The 204 is fine, as any `2xx` acknowledges the event. One exception: with async tools, a call can wait for your answer while the session stays `running`, and this event might not fire. Answer those calls on the event stream.